**How can I alert someone when the agent is stuck waiting for approval?**

*Our users start a Claude Agent SDK task and then wander off to do other things, so approval prompts sit unnoticed. I'd like to send a notification outside the app. Where does that belong?*

Use the `PermissionRequest` hook. In the Claude Agent SDK, it is the hook for sending external notifications when a tool call is waiting for approval. It has a different job from the `canUseTool` callback (`can_use_tool` in Python), which receives the approval request and returns the user's allow or deny decision. A tool call that needs approval waits until that callback returns, so a notification sent from the `PermissionRequest` hook can bring the user back to answer it.